**Q: Windows. Server won't load in Claude Desktop, ENOENT, and the log shows `${APPDATA}` inside a path. Fix?**

When a configured Model Context Protocol (MCP) server fails to load on Windows and its logs have an error referring to `${APPDATA}` within a path, you may need to supply the expanded value of `%APPDATA%` yourself. Add it to the server's `env` key in `claude_desktop_config.json`, alongside `command` and `args`, with your own username:

```json
{
  "mcpServers": {
    "filesystem": {
      "command": "npx",
      "args": [
        "-y",
        "@modelcontextprotocol/server-filesystem@2.4.1",
        "C:\\Users\\username\\Desktop",
        "C:\\Users\\username\\Downloads"
      ],
      "env": {
        "APPDATA": "C:\\Users\\username\\AppData\\Roaming"
      }
    }
  }
}
```

Launch Claude Desktop again once the change is in place. The `npx` command may keep failing if npm isn't installed globally; `npm install -g npm` installs it.